The **Scheduled tasks** switch, found at **Organization settings > Capabilities** (`claude.ai/admin-settings/capabilities#claude-code-routines`), is the thing to check when Claude replies in Slack with "Claude Tag is unavailable because Routines aren't enabled for your organization…". If the switch is off, an admin turns it on, and after that anyone can mention `@Claude` again. If the switch is not off, contact your account team.